Suppose a team sends images in direct Messages API calls and also in Claude Managed Agents sessions, and wants any Claude model to work in both without a base64-only limit on image sources. Three platforms fit that description of vision support: Claude Models on Google Cloud (Anthropic managed), Claude Platform on AWS, and the Claude API itself.